For a garden center's staff-training tool, a Go developer lists the `pptx` presentation skill in the request and leaves `Tools` empty, assuming the skill is self-sufficient. The developer also expects some separate call for retrieving the finished deck.

Both assumptions need correcting. Agent Skills on the Messages API need a code execution tool in the same request, and the files that a skill generates are read like any other code execution output. In the Anthropic Go SDK, add the non-beta tool beside the container on `client.Messages.New`:

```go
Container: anthropic.MessageCreateParamsContainerUnion{
    OfContainers: &anthropic.ContainerParams{Skills: skills},
},
Tools: []anthropic.ToolUnionParam{
    {OfCodeExecutionTool20260521: &anthropic.CodeExecutionTool20260521Param{}},
},
```

To retrieve the deck, loop over the result blocks in `response.Content`, check `b.Content.Type`, collect each `FileID` from `b.Content.Content`, and download it:

```go
file, err := client.Files.Download(ctx, id, anthropic.FileDownloadParams{})
```

The returned `file` is an `*http.Response`; copy `file.Body` and then close it.